Fragua Data USA is a plugin listed in the Claude marketplace on claude.com. It provides U.S. real estate market data, and that data comes from Fragua by Atlas Real Estate Analytics. The marketplace page for the plugin summarizes it in a single line: "U.S. real estate market data from Fragua by Atlas Real Estate Analytics." An "Add to Claude" link appears on the same page.